**Q: I don't code, so the Model Context Protocol is only for developers and I can ignore it. Fair?**

Not by Anthropic's account, which positions the Model Context Protocol (MCP), its open standard for connecting language models to external systems, for three audiences. Developers get a standardized way to build integrations once and have them work with any compatible AI. Enterprises gain secure, IT-controlled AI connectivity that scales across their organization. Consumers can connect their favorite tools to AI instantly, with no technical knowledge required. That last group includes you: Anthropic says MCP makes it easier for end-users to automate tasks and avoid copying and pasting across tabs.